**Q: What was calling a long-running tool with status updates supposed to look like from the host app's side in MCP's tasks proposal?**

SEP-1686 (Tasks, created 2025-10-20) sketches it in non-normative TypeScript pseudocode written against the v1 SDKs. A new low-level client method, `beginCallTool`, starts the tool call and returns a `PendingRequest`:

```typescript
const pending: PendingRequest<CallToolResult> = await client.beginCallTool(
  {
    name: "analyze_dataset",
    arguments: { dataset: "large_file.csv" },
  },
  CallToolResultSchema,
  {
    keepAlive: 3600000,
  },
);

const result = await pending.result({
  onTaskStatus: async (task) => {
    await sendLatestStateSomewhere(task);
  },
});
```

The third argument sets `keepAlive`, the retention duration in milliseconds. The host awaits `pending.result` with an `onTaskStatus` callback and can assume that tasks are supported, leaving the SDK to handle the fallback case internally. This is an illustration from a historical record of the experimental tasks feature in the `2025-11-25` specification.